The `/comps` command in Anthropic's anthropics/financial-services repository gives both its Operating Statistics section and its Valuation Multiples section the same five summary statistics for each metric: Maximum, 75th percentile, Median, 25th percentile and Minimum. The output template marks these as Excel formulas, with `=QUART` standing for the quartile calculation. Shown here for the first two metric columns:

```
│ Maximum  │ =MAX    │ =MAX    │
│ 75th %   │ =QUART  │ =QUART  │
│ Median   │ =MEDIAN │ =MEDIAN │
│ 25th %   │ =QUART  │ =QUART  │
│ Minimum  │ =MIN    │ =MIN    │
```